**`effort` belongs to `model`, not to the agent's top level**

`effort` sets the effort level for an agent in Claude Managed Agents, and it is a key inside the agent's `model` field. That field accepts a bare model ID string or an object, and only the object can hold the level:

```json
{
  "name": "Code reviewer",
  "model": {"id": "claude-opus-5-6", "effort": "high"}
}
```

Five level names exist: `low`, `medium`, `high`, `xhigh` and `max`.